**Q: Our Claude bill jumped and all I know is the total. Is there a way, from code, to see where the money went, ideally down to the person or bot responsible?**

Query the Usage and Cost Analytics API, a beta API that reports your organization's historical token usage and cost. You choose the dimensions for the breakdown. Spend and tokens can be attributed by:

- workspace
- API key
- model
- service tier
- the identity behind each request, meaning the user or service account that made it

The last item covers your "person or bot" question. If yours is a Claude Console organization, the data will look familiar, since it is similar to what the Console's Usage and Cost pages show. Dollar figures come from `GET /v1/organizations/analytics/cost`, and token and request counts come from `GET /v1/organizations/analytics/usage`.